**Four mistaken assumptions about Claude API structured outputs**

Structured outputs cover JSON outputs (`output_config.format`) and strict tool use (`strict: true`). Each belief below sounds plausible and leads to a bug.

**"A schema is compiled once and never again."** A new schema does carry a one-time compilation delay on its first request, and a 24-hour cache serves later requests. On Claude Opus 5.6 and Claude Sonnet 5.6, though, the same JSON output schema can be compiled again later, and compiling often can return a 429 or 529.

**"Citations can be added to a JSON response."** A request with both gets a 400 error. Prefilling the message is also incompatible. Web search does work with structured outputs on Claude Opus 5.6 and Claude Sonnet 5.6, but no citations appear in the JSON.

**"An up-to-date SDK never runs a broken tool call."** Updating is necessary, because older SDK tool runners (beta) can execute a `tool_use` block whose input is incomplete. It doesn't close every path. In current releases, `generate_tool_call_response()` / `generateToolResponse()` runs such a call, and so does adding the turn through `pushMessages()` or `setMessagesParams()`. The `run_tools_eagerly` / `runToolsEagerly` option lets a complete call run before the response's stop reason arrives.

**"Enough retries fix any mismatch."** On Claude Opus 5.6 and Claude Sonnet 5.6, resending seldom helps if the input is missing a required value or describes a case the schema has no way to express. Such a request should be logged or handed to a person. The schema should have a place for every reply, with `null` permitted wherever the prompt permits a missing value. Beside an `enum`, that is written with `anyOf`:

```json
{"anyOf": [{"type": "string", "enum": ["low", "high"]}, {"type": "null"}]}
```